Faster patching comes from a changed process, because urging staff to hurry works for few organizations. Findings reach the right team automatically once each asset and repository has an assigned owner. Priority should follow whether a flaw is exploited and reachable in the environment, drawing on inputs like EPSS and SSVC instead of relying only on the CVSS score. OS updates, dependency security fixes, and base image rebuilds can be agreed as pre-approved change classes that skip slow steps such as change boards. Anthropic's Michael Moore makes this argument in "Seven security projects for defenders to start now" (December 18, 2026).